**The current official MCP reference servers**

The Model Context Protocol (MCP) has seven current official reference servers: Everything, Fetch, Filesystem, Git, Memory, Sequential Thinking and Time. Their source code is kept on GitHub in the `modelcontextprotocol/servers` repository, each in its own folder under `src/`. The folders are `src/everything`, `src/fetch`, `src/filesystem`, `src/git`, `src/memory`, `src/sequentialthinking` and `src/time`. These servers demonstrate core MCP features and SDK usage.